**Q: My understanding is that Zoom Marketplace scopes are set for each individual operation, so I need to look them up one by one. Correct?**

Yes, that matches what the Zoom plugin's Marketplace API reference says. The file, `marketplace-apps.md` in Anthropic's knowledge-work-plugins repository, notes that scope names are defined per operation and frequently use granular names. It tells you to check the Zoom API Hub operation page for the exact scopes before implementation. Its own endpoint tables list only the method, endpoint, summary and operation ID, with no scope column. Before writing a call to `GET /marketplace/apps` (`ListApps`), for example, open that operation's API Hub page and read the scopes there.